**Q: We're on Claude's Team plan. Anything needed before we can use the new Google file connectors?**

Yes, an Owner has to enable them first. That requirement applies on both Team and Enterprise plans. The connectors are for Google Docs, Sheets, and Slides, and they let Claude create and edit your Google files from a chat in Claude. Anthropic announced them on October 6, 2026, together with the Claude for Google Workspace add-on, and like the add-on they were in beta at that date. If you are a member of a Team or Enterprise plan and the connectors haven't been enabled, an Owner is the person to ask.